**Q: The Client Snapshot in a Claude for Financial Advisors `/pre-meeting` doc comes from my CRM, right?**

Yes. According to the plugin's Miller demo, a fictional sample of what the `/pre-meeting` skill produces, on a real client the Client Snapshot is pulled from the advisor's CRM, and it names Redtail, Wealthbox or Salesforce. The sample snapshot shows household members (Jordan, 61, and Casey, 58), client tenure (since 2016), assets under management ($2.41M across 4 accounts), the individual accounts with balances, risk profile (Moderate, 60/35/5 target) and upcoming dates, such as Jordan turning 62 in March. Those Miller values are illustrative and were drawn from no system.